**No SDK in my provisioning script, just curl. Which endpoint and headers add a workload authorization grant credential?**

POST to the vault's `credentials` path with `auth.type` set to `wag`. Workload authorization grants are a Claude Managed Agents beta, available by request, that let an agent call an MCP server as itself.

```bash
curl --fail-with-body -sS \
  https://api.anthropic.com/v1/vaults/vlt_011CZkZDLs7fYzm1hXNPeRjv/credentials \
  -H "Authorization: Bearer $(ant auth print-credentials --access-token)" \
  -H "anthropic-version: 2026-10-21" \
  -H "anthropic-beta: managed-agents-2026-04-01" \
  -H "content-type: application/json" \
  -d '{
    "display_name": "Tickets",
    "auth": {
      "type": "wag",
      "mcp_server_url": "https://mcp.example.com/mcp",
      "scope": "tickets:read"
    }
  }'
```

Swap in your own vault ID, server URL, and scopes. The token shown comes from CLI sign-in, but any supported credential works in that header. Admin API keys aren't supported.